Catching what a first reader overlooked means reviewing every contract, including those where nothing was flagged. A Claude Managed Agents (beta) developer can ask for this in a prompt: assign each contract its own agent, have a second agent go over all of them for missed items, and redo and re-review whatever fails. Such wording guides how the agent structures the background program that coordinates those agents. That program executes as a workflow run under dynamic workflows, a feature unavailable on Amazon Bedrock.